**Minimal Python example of a Sonnet agent with an Opus advisor in Managed Agents?**

This creates a Claude Managed Agents agent that works on `claude-sonnet-5-5` and can consult `claude-opus-5-5` mid-turn as its advisor, a more capable model that reviews the conversation and returns guidance. It needs `anthropic>=0.121.0` and the beta header.

```python
import anthropic

client = anthropic.Anthropic()

SYSTEM = """You are a backend engineer designing HTTP APIs.
Consult your advisor with the advisor tool before any decision
that would be expensive to reverse. Do routine drafting yourself."""

designer = client.beta.agents.create(
    name="api_designer",
    model={"id": "claude-sonnet-5-5"},
    system=SYSTEM,
    tools=[{"type": "agent_toolset_20260401"}],
    multiagent={
        "type": "coordinator",
        "agents": [{"type": "advisor", "model": "claude-opus-5-5"}],
    },
    betas=["managed-agents-2026-04-01"],
)
```

The working model goes in `model`, and the advisor goes in `multiagent.agents`. The system prompt tells the working model when to consult.